Three rows for one work order do not necessarily make three duplicates. In the example of WO-88201, the rows of 509 and 480 both sit at 07:00 and collide, while the row of 95 belongs to the separate 23:00 shift. The report therefore gives both figures, three rows in total and two colliding, with the count drawn from the query at the tab's grain. That is how a duplicate key (mismatch class 8) is counted in `daily-production-report`, a skill in Anthropic's Claude for Manufacturing plugin.